A vendor of warehouse slotting software has two products. One is a dashboard whose Claude calls all leave from the vendor's servers. The other is an agent that writes and runs scripts in a sandbox for one distributor at a time. Distributors pay for Claude usage in both, through Linked billing on Claude Platform (OAuth, in beta).

The two call for different credentials. The vendor doesn't fully control what runs in the sandbox, so the agent should use the distributor's own OAuth access token, which can bill that distributor and nobody else. A bug or leak in the sandbox then can't run up charges for other customers. A single-tenant deployment fits the same pattern.

The dashboard needs none of this. When every request that bills a customer originates in your own back end, you bill customers as your operator service account.